On Monday a paralegal reported an error after clicking **Bad response** under a reply, though chatting worked normally. The firm's administrator then noticed a gap in the weekend's usage data and wondered whether the two were connected.

They can share one cause. Claude Desktop on third-party (3P) exports session activity to the organization's OpenTelemetry collector, and if that collector refuses requests or can't be reached, the app carries on working and drops the affected telemetry batches. It displays no error for this, with one exception: a user who sends a rating of a reply sees one, because the rating fails. Rating replies in the Claude tab is available in Claude Desktop 20.3155.0 or later.

The administrator can't count on the app to signal a collector outage. To check, he sends a message in the app and looks in the collector's own request logs for incoming data.